**How many helpers can run at the same time**

Ravi, a QA engineer, runs wide test sweeps with Claude Code on a workstation and on a small virtual machine. The virtual machine seems to run fewer helpers at once, and he wants to pick the number himself.

He is meeting the concurrent subagent limit, the cap on how many subagents (delegated assistants with their own context) Claude can run at once in a session. From Claude Code v2.1.349, the default depends on the machine's memory: 64 subagents with more than 4 GB, and 32 subagents with 4 GB or less. If Ravi's virtual machine has 4 GB or less, it gets the lower figure. To change the limit, he sets `CLAUDE_CODE_MAX_CONCURRENT_SUBAGENTS` to a positive whole number, such as `16`.